**Q: How do I get Cyera watching our Claude Enterprise usage, and is it a long project?**

Deployment takes just minutes, and you get started by contacting your Cyera sales rep. Cyera integrates with Claude Enterprise through the Claude Compliance API, which lets security platforms monitor Claude activity. It gives security teams visibility into conversations, files, and user activity. Every interaction is analyzed through OmniDLP and enriched with Cyera's 95%-precision data classification and risk scoring. That helps teams identify sensitive data exposure, detect risky or unsanctioned behavior, and maintain audit-ready oversight from day one. On the Claude side, your organization's Primary Owner must enable the Compliance API from Organization settings > API, because only that role can turn it on or off.